Starting from scratch with an AI assistant for every new slide deck or quiz is a weaker approach than building on the course context the assistant has already been given. An educator therefore keeps that context in play and adds only what the new item requires, such as presentation style for slides or the level of understanding a quiz should assess. In the AI Fluency for Educators course on Claude Academy, this practice is how Description, one of the four Ds, applies to material creation.